An on-call engineer patches the function that has been paging her all night, and the same alert fires again. Was the fix wrong?

It may not have been, as Twilio's Michael Carpenter found while building the Feature Factory with Claude Code. A Twilio function was throwing errors because a response body was passed as an object instead of a string, which crashes the serverless runtime. He fixed it, but alerts continued because a second, unrelated bug produced the same error code.

Carpenter recounts that once both root causes were understood, Claude searched the entire codebase with a single regex and found 29 more instances of the same pattern across different files, in seconds. Each was a latent bug waiting to fail. He says a human would have fixed the one function and moved on. His account names no model version.